Setting `egress.swap_header_names` on a self-hosted Claude Managed Agents server defines the request headers into which the egress gateway can place a credential's value. The default is `Authorization`. Your own list doesn't extend that default but replaces it, so keep `Authorization` among the headers you name. Like the other egress settings, it needs `egress.gateway_enabled: true`, and the server doesn't start if it's set without that.